**Q: I'm new to this. My Swift prototype uses Claude for Foundation Models in the Simulator. What credentials do I need now, and what changes when I ship?**

Shipping requires either App Attest or a proxy on your own back end. App Attest lets you ship without a back end, while the proxy routes requests through a server you run.

Development is different, because App Attest doesn't work in the Simulator. To develop without it, use a Developer API key scoped to one workspace, obtained from the Claude Console at platform.claude.com.

In this beta package, which connects Claude to Apple's Foundation Models framework, you pick the credential with the `auth:` parameter of `ClaudeLanguageModel`. The options are `.appAttest`, `.proxied`, and `.apiKey` for development.